**Q: Does Anthropic set its own ad cookies, or do they belong to other companies? Which ones?**

Every marketing cookie Anthropic lists for its websites is a third-party cookie, and none is first party. All of them share the same stated purpose, targeted marketing. Six companies supply them: Google, Facebook, Reddit, TikTok, Twitter and Microsoft. Google's entry is a group described as various Google Advertising cookies, with various domains and lifespans, while the other five companies' cookies are named individually.

Marketing cookies are not necessary to deliver Anthropic's Services. To control how and when your personal data is shared or used, use Anthropic's privacy choices or enable global privacy controls in your browser.